The Historical Income Statement table is a Word table that Task 5 (Report Assembly) of Anthropic's initiating-coverage skill tells Claude to create under a level 3 heading. Claude uses the XLSX skill to extract the entire Income Statement tab of the financial model, which runs 40-50 rows. Every year column is kept: the workflow shows historical years 2020A-2024A plus projected years 2025E-2029E. All line items appear, among them Revenue, COGS (cost of goods sold), Gross Profit, Operating Expenses, EBITDA and Net Income.